When no check run turns up on a test pull request during setup of Code Review in Claude Code, the next action depends on how the repository triggers reviews. Where reviews are automatic, a draft pull request has to be marked ready for review. Where reviews are requested by comment, someone with write, maintain, or admin permission posts `@claude review` to get the first one going. That second case is a repository set to **Manual (@claude review)**.